A car-dealership chain shows each Claude cap for its lead-reply workspace as a percentage of the company figure. The current script downloads the company list separately just to get the denominators.

The Rate Limits API already supplies them for overridden limiters. On `/v1/organizations/rate_limits`, a limit is a plain pair:

```json
{ "type": "requests_per_minute", "value": 4000 }
```

In the default response of `/v1/organizations/workspaces/{workspace_id}/rate_limits`, it gains two fields:

```json
{
  "type": "requests_per_minute",
  "value": 1000,
  "org_limit": 4000,
  "source": { "type": "workspace" }
}
```

`org_limit` is the organization's value for the same limiter, so these example numbers give 25 percent. `source` marks `value` as an override stored on the workspace. The division needs a guard, because `org_limit` is `null` when the organization has no configured limit for that limiter type. Both endpoints require Admin API credentials.